# Questions about pacing and watching an MCP Inspector load test

**What separates concurrency from rate?**
In MCP Inspector load testing, concurrency caps how many calls to the MCP server are in flight at the same moment. `--load-concurrency <n>` sets it, with a default of `10`. Rate caps how many calls are started each second. `--load-rate <n>` sets it across all workers, spaces the starts evenly, and is unlimited by default.

**Are those settings available in the web client?**
Yes. The load test panel loads the selected tool or a pasted scenario, and it has fields for concurrency, rate, duration or request count, and warm-up. Leaving the rate empty runs as fast as possible. Comma-separated **Steps** produce stepped load by concurrency or by rate. **Start** begins the run.

**How do I keep a run's first calls out of the numbers?**
Add a warm-up. `--load-warmup <sec>` runs for that many seconds beforehand at the run's own concurrency and rate, and none of those calls enter any figure.

**What can I see during a run?**
The command line prints a progress line on stderr, every `5` seconds unless `--load-progress <sec>` says otherwise. The web client shows a progress line with the call count so far and the most recent p50 and p99 latencies, and its **Stop** button ends the run early.

**Can I see the run over time rather than as one total?**
`--load-interval <sec>` adds a time series made of buckets of that length.

**What does the web client show at the end?**
It renders tables: counts and rates, latency percentiles for successes and failures, and any warm-up, steps, stages and error messages. These are the fields that the command line reports.